**Requests in progress aren't cut off when the money runs out**

Picture twenty Claude API calls running for one customer when spend passes the monthly amount that customer allowed. All twenty finish, including the one that tipped the total over, which pushes spend past the allowance by more than a single call would. Later calls are refused until the customer lifts or deletes the amount, or until the next month opens at 00:00 UTC on its first day. This is how an app's spend cap behaves under Linked billing, a Claude Platform beta.